A data engineer named Lucia has Claude Code authenticating through her company's federated identity setup in a normal terminal session. She adds `--bare` to a nightly script, and the same environment variables no longer seem to have any effect.

This is expected. Claude Code skips Anthropic profiles (named credential configuration files) and Workload Identity Federation variables in three places:

- bare mode, which is what `--bare` turns on
- Claude Desktop
- cloud sessions

In these three, setting `ANTHROPIC_PROFILE`, or the pair `ANTHROPIC_FEDERATION_RULE_ID` and `ANTHROPIC_ORGANIZATION_ID`, changes nothing, because they are never read. For her bare mode script, Lucia can authenticate with `ANTHROPIC_API_KEY` or an `apiKeyHelper` script. Cloud sessions always use subscription credentials.